An inline MCP App viewed in Claude on web or desktop can have its bottom covered by the composer, where users type messages. A control pressed right up against an edge of the app is therefore a poor placement on any platform. This is a case of safe areas, a concept that isn't specific to mobile for these interactive in-conversation interfaces.